When a person must review a tool's calls before execution in Claude Managed Agents (beta), server evaluation does not meet the requirement. Under `auto`, anything the server allows proceeds with nobody having reviewed it, and what it does may be impossible to undo. The policy that holds every call until you approve it is `always_ask`, and it should be set on each tool that needs human review.